A gym manager wants to advertise a spring membership offer on Facebook with designs he saved in QuickDesign, but he does not know the identifiers of his ad account, his Facebook page or his designs. The QuickDesign CLI has lookup commands to run before publishing:

```bash
quickdesign meta accounts --human        # ad_account_id (act_…)
quickdesign meta pages --human           # page_id
quickdesign meta pixels --account act_X  # optional
quickdesign design list --limit 20
```

The first command returns the `ad_account_id`, which has the form `act_…`; its output also shows the account's currency, which matters for `--budget` later. The second returns the `page_id`, which `quickdesign meta publish` requires. The pixel lookup is optional, though it is recommended for the `OUTCOME_SALES` objective. The last command lists designs in his own library so he can pick the ones to turn into ads.